High ledger volume makes date the single most useful filter for narrowing match candidates, according to a TRES Finance skill for Claude Code, and date matters whether the search runs from transaction to bill or from bill to transaction. When no transaction hash has been supplied, Claude is therefore told to request the transaction date or a rough date range every time, and to invite the user to paste the hash if they have it. The skill that sets this rule is tres-invoice-bill-matching.